Museum volunteers send a collections app whatever they have: old `.xls` inventories, XML exports, scanned labels and notes in Markdown. The developer has begun writing a converter that turns everything into CSV before Claude sees it.

For these formats the converter is unnecessary. The code execution tool gives Claude a sandboxed container with Python, and that Python environment can process various file types uploaded through the Files API. They include CSV, Excel (`.xlsx` and `.xls`), JSON, XML, images (JPEG, PNG, GIF and WebP), and text files such as `.txt`, `.md`, `.py` and others.

Each file goes up in its original form and is referenced with a `container_upload` block in a request that includes the tool. In Python, with `client` as an `anthropic.Anthropic()` instance:

```python
from pathlib import Path

file_object = client.files.upload(file=Path("inventory.xls"))

content = [
    {"type": "text", "text": "List the items with no acquisition date"},
    {"type": "container_upload", "file_id": file_object.id},
]
```